**Q: If I tweak my agent's system prompt in Claude Managed Agents, does that overwrite the old definition? I assumed an update just edits the record in place.**

It doesn't edit in place. In Claude Managed Agents, an agent is a persistent object that holds the model, system prompt and tools, and it is immutable per version. An update that changes the agent produces a new version and leaves the existing one as it was.

With the Java SDK, which exposes the feature under the beta namespace, you make the change through `client.beta().agents().update(...)`. Editing the system prompt that way gives you a new version, while the version you started from keeps its original prompt. To see the versions that an agent has accumulated, call `client.beta().agents().versions().list(agent.id())`.